**Q: I deployed an `allowedMcpServers` list for the two MCP servers on our runner host, and now the Linear connector is gone from our self-hosted Claude Code sessions. I thought that setting only covered servers we configure ourselves. Is this a bug?**

It's expected behavior. Claude Code applies the `allowedMcpServers` and `deniedMcpServers` policy settings to three groups: claude.ai connectors that Anthropic delivers, servers you seed from the runner host, and servers users add. An allowlist written for other servers therefore blocks delivered connectors too. The same two settings are how you deliberately keep a particular connector out of sessions in a self-hosted environment (public beta on Team and Enterprise plans). To get connectors back alongside a URL-based allowlist, add entries matching Anthropic's proxy paths: `https://api.anthropic.com/v2/ccr-sessions/*`, `https://api.anthropic.com/v1/code/sessions/*`, and `https://api.anthropic.com/v1/code/mcp/*`.